**An allowed command refused in the GitHub Action**

Sofia runs the Claude Code GitHub Action in auto mode to tidy pull requests. An allow rule matches her lint script, yet a run that passed a path beginning with `~` was refused.

Claude Code 2.1.359 (January 5, 2027) changed auto mode in SDK apps and the GitHub Action. Bash commands that contain syntax such as `$` or `~` are now checked, and they can be refused even if an allow rule matches. A matching rule alone therefore no longer guarantees that such a command runs.

One exception remains: an exact rule for the whole command still skips the check. Sofia writes an allow rule that spells out the complete command, `~` path included. A developer whose SDK app uses auto mode handles commands with `$` variables the same way.